**Q: I came across a Zscaler plugin in the Claude marketplace. What is it actually for?**

It is for managing the Zscaler cloud security platform. The listing at claude.com/marketplace/plugins/zscaler describes four kinds of work: creating and managing policies, troubleshooting connectivity, auditing security configurations, and investigating incidents. These tasks are described as spanning the full Zscaler ecosystem rather than a single product. The slash commands give concrete examples. `/create-access-rule` creates an access policy rule in ZPA, Zscaler's private access product, while `/audit-ssl` audits SSL inspection rules in ZIA, its internet access product. The first is policy creation and the second is a configuration audit.